A hair salon's booking helper gets `529` errors whenever it tries to save something. The developer assumes a traffic spike, wraps the calls in a retry loop and goes to lunch.

Load is only one explanation. With self-hosted Claude Managed Agents on Docker Compose, a `529` on requests that write data can also mean that Docker's disk is full, and that has to be checked right away. On Linux:

```bash
df -h
```

If the disk has room, retrying is the right response, because the server might be under load. If it's full, time is short. Session volumes share that disk with the database, and PostgreSQL can stop within minutes, after which reads fail as well. Recovery means deleting an unneeded session volume to free space and restarting PostgreSQL.